**Five mistakes to avoid when getting Enterprise Frontier Safeguards**

These errors come up around access to Enterprise Frontier Safeguards (EFS), a beta offering on Claude Platform.

**Hunting for terms that you don't need to accept.** An organization that the Anthropic account team has already given access skips acceptance. A **Configure** button for **Enterprise Frontier Safeguards** on the Claude Console's Programs page confirms that access is in place.

**Picking Internal use for a mixed organization.** When one organization serves both your own team and outside users, select **Customer use** in the Verification Portal. The portal can create or link a separate **Internal use** organization, and you move internal traffic into it. The link between the two is permanent either way.

**Answering No to the PHI question on the wrong organization.** For a linked organization that processes no protected health information (PHI) but lacks access, you click **Change** at the end of the portal's EFS page and answer the question, or ask the account team if you can't find it. A company with a Business Associate Agreement (BAA) and Legacy Zero Data Retention (ZDR) must not give that answer for its current organization, which might already hold PHI.

**Expecting a settings change to clear stored copies.** Workspaces configured to retain data may keep copies of API requests and responses in Anthropic-managed storage or your own bucket. Later changes to workspace or organization settings don't remove those already kept.

**Assuming every kept copy is readable.** Your team can open one only if **Safety Case and Transcript storage** is connected or Anthropic flags it for your review.